**No warning shown, so are the hooks running?**

*Q: No message about hooks appeared in my Claude Desktop SSH session. That means the plugin's hooks are active on the host, right?*

A: Silence doesn't prove that. When a plugin runs on the host without its hooks, the session shows a message such as `A plugin from your organization runs without its hooks on <host>` plus the reason, or `A plugin from your organization has hooks that can’t be sent over SSH, so it runs without them on <host>.` Some of these appear only the first time on a given host.

In other cases nothing appears at all. For example, there is no message when `allowManagedHooksOnly` or `disableAllHooks` on the device is also stopping plugin hooks in local sessions.